Kwame wants every sample project in the Anthropic SDK for TypeScript's ecosystem tests to exercise one more SDK call, and he is unsure whether he has to edit each project separately.

He does not, because the common checks live in two shared files. `shared/cases.ts` holds the SDK calls that every project runs; they throw on failure and use only web-standard globals. `shared/type-tests.ts` holds the `@ts-expect-error` checks that every project compiles. Kwame's new call therefore belongs in `shared/cases.ts`, written to throw on failure and limited to web-standard globals.

A project's own files have a narrower job. They register the cases with the project's test runner or harness and add what is specific to that project, such as module resolution, runtime-specific uploads or extra compiler flags.